A prompt line like "After every 3 tool calls, summarize progress" exists to make an agent report its status partway through a long task. On Claude Sonnet 5 such forced check-ins are worth removing as an experiment, since the model already keeps the user informed at regular points across long agentic runs. These messages, called user-facing progress updates, are of higher quality on Claude Sonnet 5.